At a solar-installation firm, a developer is writing two sets of directions for Claude. One runs a database migration whose steps must go in exact sequence. The other reviews teammates' code. She cannot decide how strict either should be.

Authors of Agent Skills on Claude Platform call this choosing the degree of freedom: the level of specificity should match how fragile and how variable the task is. A useful picture is Claude as a robot exploring a path. On a narrow bridge with cliffs on both sides, only one way forward is safe, so the Skill gives specific guardrails and exact instructions, which is low freedom. In an open field with no hazards, many paths lead to success, so the Skill gives general direction, which is high freedom. Her migration is the bridge, and her code review is the field.